**`! <command>` and `claude --bg --exec`**

`! <command>`, typed in the `claude agents` view of Claude Code, ran a shell command as a background session beginning with version 2.1.154 on May 28, 2026. The user could attach to that session and detach from it. The same capability was available from the command line, with the shell command in quotes:

```bash
claude --bg --exec '<command>'
```